**How to start extracting web content with the Firecrawl plugin for Claude Code**

**Step 1: Install and sign in.** Once the Firecrawl plugin is installed in Claude Code, run the following command. It lets you sign in to Firecrawl in your browser.

```
/mcp
```

**Step 2: Decide how much of a website you need.** Two of the plugin's slash commands, the typed commands that begin with a forward slash, differ in scope. For one page, use the scrape command, which extracts a single webpage as clean markdown:

```
/firecrawl:scrape
```

For a whole site, use the crawl command, which crawls an entire website and extracts content from it:

```
/firecrawl:crawl
```

**Step 3: Ask in conversation when you prefer to.** Slash commands are one way to reach Firecrawl's tools, and ordinary conversation with Claude is another. You can ask Claude to scrape a URL, to search the web for information, or to gather competitive research across multiple sites. A request to scrape a particular address can therefore be written as a sentence in place of a command.

**If you run Firecrawl yourself.** A self-hosted instance is a deployment of Firecrawl that you or your organization operates. The plugin supports such instances through custom API endpoint configuration, meaning that you configure the API address that the plugin uses so that it reaches your instance.